**Q: I keep seeing two similar names in the Claude beta Messages API types, `BetaCitationConfig` and `BetaCitationsConfigParam`. How do they differ?**

Both objects have a single field, a boolean called `enabled`, and the difference is in how that field is declared. On `BetaCitationConfig`, `enabled` is a plain boolean with a default of false. On `BetaCitationsConfigParam`, `enabled` is marked optional, so the object may leave it out. The names also differ by one easily missed letter: the first uses the singular "Citation", while the param type uses the plural "Citations". With the flag turned on, either object has this shape:

```json
{ "enabled": true }
```